A developer tuning a legal-research assistant wants information from the Claude API about how her requests interact with caching, but her team prefers to wait until a feature has left beta before depending on it.

Cache diagnostics reached general availability (GA) in version 0.129.0 (2026-09-28) of the Anthropic TypeScript SDK. The feature appears as `diagnostics` on two types: `MessageCreateParams`, which describes the request, and `Message`, which describes the response. With 0.129.0 or later installed, she finds the field on both sides of a Messages call.

Two other type additions came in that release. The SDK gained the `between_tools` thinking type, and it gained `ClientToolUnion`, a type for client-executed tools, meaning tools that her own application runs. A helper function of hers that handles such tools can use `ClientToolUnion` in place of a hand-written union.